Lost context at every handoff, and more tokens spent on coordination than on execution, were the problems Anthropic saw teams run into after assigning planning, execution, review and iteration to separate agents. Anthropic cautions that each agent added to a system brings one more place where things can fail, one more set of prompts needing upkeep and one more origin of unexpected behavior. This is the overhead of multi-agent systems described in its January 23, 2026 article "Building multi-agent systems: When and how to use them."